Three weeks into her job as a junior analyst, Mei has a rough first draft of a quarterly summary and a basic question about what a churn metric means. She would like to tidy the draft and get the answer before posting anything where the whole team reads along.

Claude Tag offers a simple place for this: a direct message (DM) with Claude. A DM is the easiest place to try things before anyone else sees them. It suits shaping a draft before anyone sees it, and asking something you would rather not post in a channel. The DM is not visible to any channel.

Mei opens a DM with Claude, pastes her draft into the thread, and asks for a clearer structure, then asks her question about churn. Colleagues cannot see or correct that exchange, so work needing their input belongs in a channel.